Because a trade study goes into a plant's design record and has to be defended in review, its memo should match the form that record expects. The order of preference is the plant's memo template captured at `onboarding` (the plugin's setup step), then the format of prior trade studies, then a neutral structure. Whichever applies is named. This fallback order belongs to Step 6 of the `trade-study-report` skill in the Claude for Manufacturing plugin.